Once a holiday has passed, some Etsy listings may still carry its tags, such as Christmas or Valentine ones. A seller who asks to have those seasonal tags removed can use the Seasonal Planner for Etsy plugin for Claude, which locates the listings with leftover holiday tags and swaps the tags back. The skill that does this work is after-season-cleanup.